**Q: My teammate says any Zoom Virtual Agent flow that asks visitors for information before the chat should use an entry ID. Is that the rule?**

Not quite, because the condition is narrower than that. The Entry ID Fallback Pattern in the partner-built Zoom plugin (anthropics/knowledge-work-plugins on GitHub) states: "Use entry ID only when your flow requires pre-chat data collection that cannot be handled in campaign configuration." Two things must therefore hold. The flow has to need data gathered before the chat begins, and campaign configuration has to be unable to handle that collection. If campaign configuration can cover it, an entry ID is not called for, and the plugin's recommended Campaign-First Pattern is the one to use.